# Skill and plugin scanning: an overview

A skill or plugin written outside an organization gains access once it is installed, and one that looks helpful may have been built to misuse that access quietly. Skill and plugin scanning is the Claude security feature aimed at this risk. It inspects third-party skills and plugins for malicious content at the moment someone uploads or edits them, so the check happens before the item can run in the organization.

The feature belongs to Enterprise plans, where it covers Claude, Claude Cowork, and Enterprise plugin marketplaces.

## How a scan proceeds

Claude reads through the contents of the uploaded or edited item, searches for signs of malicious behavior, and assigns one of three outcomes: pass, warn, or fail. The work happens in the background, and most scans are complete in about one to two minutes. Because results are cached, a second upload of an identical skill gets its answer almost instantly.

## What falls inside the check

Uploads by members and by owners are both covered. Four kinds of content are examined:

- standalone skills
- plugins
- skills bundled inside a plugin
- hooks, when they ship as part of a plugin

MCP servers are not scanned at this time. Skills that reach users through a connected MCP server are also outside the scan, and they follow the same trust model as other MCP tools.

A pass means the scan did not find this particular kind of threat. It does not guarantee that a skill is safe in every respect, and it won't catch a skill that behaves in unintended ways without being malicious.